**Q: I just installed Anthropic's Small Business plugin. Is there anything in it that spells out how vendor bills get picked for payment?**

Yes. The plugin's ap-processor skill, kept in the GitHub repository anthropics/knowledge-work-plugins, has a reference file titled "Payment Run" at `small-business/skills/ap-processor/reference/payment_run.md`. It describes its own subject as "Proposing what to pay, and the gate in front of it."

The file covers two things: how the skill proposes which vendor bills to pay, and the approval the owner must give before any payment. Under those headings it sets out the order of bills in a run, automatic exclusions, cash checks, grouping by payment method, partial payments and disputes, and a made-up worked example. The plugin assists with small business workflows but does not provide financial, tax, legal or HR advice.